CodeWords is a Claude marketplace plugin whose listing says it builds, deploys, and runs automation workflows directly from conversation. It provides five workflow tools:

- `run_workflow`
- `cancel_workflow`
- `get_workflow_requests`
- `get_workflow_logs`
- `get_workflow_output`

All five have the word "workflow" in their names, and three of them begin with `get_workflow_`.